**Minimum cacheable prompt on Claude Opus 5.6**

The minimum cacheable prompt is the shortest prompt that prompt caching can cache. On Claude Opus 5.6 it is 512 tokens. Claude Sonnet 5 requires 1,024 tokens, and the 512 figure is also a drop from Claude Opus 4.8, 4.7, 4.6, 4.5 and 4.1. After migrating from any of these models, shorter prompts become cacheable without any change to your code.